**Q: What format should evidence take when an analyzer subagent cites transcripts from a Claude app's eval? "Case 12 shows the problem" doesn't help me much.**

Require two things for every trace cited during eval hill-climbing: the relevant lines quoted verbatim, and the trace file path.

```
<vN>/traces/<case_id>_rep<k>.json
```

Here `<vN>` is the variant's directory and `<k>` identifies the rep, one of the repeated runs of that case. If `report.html` was built by the full viewer, the analyzer also appends a deep link, which opens that exact rep with one click:

```
report.html#tab=transcript&ex=<case_id>&cmp=<vN>&rrep=<k>
```

When the report wasn't built by the full viewer, the quote and the file path are what the analyzer provides.